An AWS team that needs an Opus model to reason against a chosen token budget, at available rather than deprecated status, has to pick its route with care. That budget comes from extended thinking, the `budget_tokens` setting of the Messages API, and the model that fits is Claude Opus 4.5. Plain Amazon Bedrock, as opposed to bedrock-runtime, lists just Claude Haiku 4.5 for the feature. The listed options for Claude Opus 4.5 are Claude Platform on AWS and Amazon Bedrock (bedrock-runtime).